# Troubleshooting: a Linked billing customer's tokens won't refresh

These entries cover customer OAuth tokens in Linked billing, a feature of the Claude Platform OAuth beta, refreshed at `auth.claude.com`.

**Symptom: `invalid_grant`.** Stop refreshing this customer. The response carries no reason, so rule out two causes before relinking anyone:

1. The customer's organization may be suspended. Anthropic support, or your Anthropic account team if you have one, can tell you. Leave the customer linked and hold on to the refresh token, because it works again once the suspension is over.
2. All customers may have started failing together. That points to your own side, such as an archived workspace.

The remaining usual causes are an expired or already used token, an ended connection (the record tying the customer's organization to your user profile), or a connection whose workspace was archived. Link the customer again.

**Symptom: `unauthorized_client`.** Nothing was revoked. Check `error_description`; typical causes are a missing default workspace or an app that no longer has `offline_access`. Fix it and resend. One case differs: after you change or archive the operator service account, the account your back end can use to bill linked customers, every working token gets this error on refresh, and resending accomplishes nothing.

**Symptom: `invalid_client`.** Your app's client assertion JWT was rejected. Nothing was revoked, so correct the assertion and repeat the refresh.

**Symptom: `invalid_scope`.** Remove any `scope` parameter from the request, and confirm that `billing:attribution` is still on the app. The token can then be sent again.

**Symptom: the customer has no access token at all.** Check what they approved. Someone who approved only the deprecated scope has no access token of their own.